**Why is there an `ifPresent` in the middle of the Java loop that prints Claude's answer? Can't I just print each block?**

The `ifPresent` call filters the blocks. In the Anthropic Java SDK, `message.content()` gives you the content blocks of a `Message`, and getting from a block to printable text takes two `text()` calls on two different objects:

```java
message.content().forEach(contentBlock ->
    contentBlock.text().ifPresent(textBlock -> IO.println(textBlock.text())));
```

The first call, `contentBlock.text()`, is paired with `ifPresent` so that the inner lambda runs only for blocks that hold a text block; other blocks are skipped. The second call, `textBlock.text()`, is made on that text block and yields the text you actually want to print. If you compile on a JDK earlier than 25, write `System.out.println(...)` where the snippet has `IO.println(...)`.